On a Windows machine, code that calls the Claude API finds an `ant` CLI sign-in made in Windows Subsystem for Linux (WSL) when the code runs in WSL as well. Keep the sign-in and the code together in that environment. To get the `ant` CLI into WSL in the first place, use the same curl command as on macOS and Linux:

```bash
curl -fsSL https://platform.claude.com/install/ant.sh | sh
```